**Q: IND safety report deadline: 15 calendar days, yes? And counted from when?**

Yes, 15 calendar days is the outer limit. Under 21 CFR 312.32(c)(1), as quoted in the FDA clinical protocol template of Anthropic's clinical-trial-protocol skill, the sponsor must notify FDA and all participating investigators of potential serious risks in an Investigational New Drug (IND) safety report. The notice is due as soon as possible, "but in no case later than 15 calendar days after the sponsor determines that the information qualifies for reporting." The clock therefore runs from the sponsor's determination. The risks may come to light from clinical trials or from anywhere else.